**What sender types should I expect for flagged messages on Claude Platform?**

We call Claude with a mix of personal keys, workspace keys, and service accounts.

**Answer:** The `actor` field of a message read in the Safety Cases API (beta, part of the Compliance API) names the recorded sender, and on Claude Platform its type follows the credential that sent the message:

| How the message was sent | `actor` type | Fields |
| --- | --- | --- |
| Personal key or a user's sign-in | `user_actor` | `user_id`, `email_address` |
| Workspace key | `api_actor` | `api_key_id` |
| Service account | `service_account_actor` | `service_account_id` |

Your mix can therefore produce all three. Handle a `null` actor as well, which means no sender was recorded, and accept types you don't recognize, since Anthropic can add more.